A consultancy maintains two customer-service bots: one for a bakery chain on Claude Platform and one for a ferry operator on Claude Platform on AWS. Both review tools are refused with a 403 when they fetch a flagged message, and the developer hopes that one fix covers both.

The fix for a 403 on a Safety Cases API message read (a request to read a flagged message) depends on the platform. For the ferry operator, as on Claude Models on Google Cloud (Anthropic managed), the job is to check the setup against each "Get access" step.

The bakery's bot needs a different check. On Claude Platform, send an access token for flagged messages with the `flagged_messages:read` scope, belonging to a user or service account with the admin role. Unset `ANTHROPIC_API_KEY` and `ANTHROPIC_AUTH_TOKEN` if they hold other credentials, and send from an allowed address if the organization has an IP allowlist.